The image-enhancer skill is one of the two components of the Image Enhancer plugin in the Claude marketplace. Its description says to use it whenever a person asks for a blurry, noisy or old photo to be "enhanced, unblurred, restored or sharpened." The skill delivers the photo as a finished file, and it does so with Image Enhancer by MegaScenes.